**Where the Managed Agents toolset runs**

Claude Managed Agents gives an agent a set of built-in tools that Claude uses autonomously within a session. This agent toolset contains `bash`, `read`, `write`, `edit`, `glob`, `grep`, `web_fetch` and `web_search`. Its status is beta, and the choice of model does not change that: the toolset is in beta on every model.

Three platforms offer it, each through the Managed Agents API.

| Platform | Status | Models | Missing tools |
| --- | --- | --- | --- |
| Claude API | Beta | All models | None listed |
| Claude Platform on AWS | Beta | All models | None listed |
| Amazon Bedrock | Beta | All models | `web_fetch`, `web_search` |

Two of these platforms have AWS associations, and they are easy to confuse. Claude Platform on AWS shares its availability with the Claude API. Amazon Bedrock is the one that differs, because the web fetch and web search tools are not available there. The restriction belongs to the platform, so switching to another model on Bedrock does not bring the two tools back.

An agent on Amazon Bedrock still has a way to search the web. It can use AWS's Web Search Tool, which it reaches through Amazon Bedrock AgentCore Gateway. That route is offered for web search specifically.